A tool loop on the Claude Messages API is the exchange in which Claude calls a tool on the way to an answer. With one tool call, it spans two requests. Request one returns Claude's call to the tool. Request two returns the final answer. The second request is your code's responsibility: it is built from the content of the first response, together with the tool's result.